**Q: Beta header is set, message shape looks right, yet I get `output_config.effort requires a model that supports per-turn effort; this model does not`. What am I missing?**

The model is the problem. That 400 error comes back when a per-message effort change (the beta that sets a new level through a `system` message) reaches a model that lacks the feature. Claude Fable 5 is one example. Move to a supported model such as Claude Fable 5.1 or Claude Opus 5.6, after checking that your platform offers the beta for it. The wording differs on Amazon Bedrock: there, unsupported models respond with `Extra inputs are not permitted`, and Claude Opus 5 gives that same response.